**Q: Which Keel tools cover backtesting?**

The Keel plugin for Claude lists five tools with the `keel_backtest_` prefix:

```
keel_backtest_run
keel_backtest_compare
keel_backtest_positions
keel_backtest_summarize
keel_backtest_watch
```

Keel is a plugin for building and testing systematic strategies on Hyperliquid crypto perpetual futures (perps). A backtest evaluates a strategy against past data, and in Keel it uses real Hyperliquid history with fees and slippage. With the plugin connected, you can backtest your strategies and compare runs side by side, and Claude explains the results. Keel warns that backtest results do not predict future returns.